`deny_reason` is the per-request explanation your AI security server can return when it denies a request or file in Claude Enterprise Inference hooks. When present, it opens the error the end user sees. A blank line follows, then an appended message with three possible forms: your **Custom blocked prompt message** (at most 500 characters, typically a contact or where to ask for an exception), a built-in default that sends users to their administrators when no custom text is set, or nothing at all if you switch the appended message off.